**Building a viewer for Compliance API local session transcripts. How many kinds of content block must it render?**

Three: `text`, `tool_use` and `tool_result`. The local session messages endpoint, available to Claude Enterprise organizations, normalizes MCP tool calls and results into the two tool shapes. It does the same for most server tool calls and results, though not all. Any other block type arrives as a placeholder of the form `[<block type> content not shown]`.

A `tool_result` holds five fields besides its type, and its `content` is an array of `text` entries:

```json
{
  "type": "tool_result",
  "tool_use_id": "toolu_01AbCdEfGhIjKlMnOpQrSt",
  "name": "Read",
  "is_error": false,
  "content": [{"type": "text", "text": "def test_login_expiry():\n    ..."}],
  "truncated": false
}
```